**Q: The Helm install of our Claude Enterprise MCP tunnel created a NetworkPolicy without errors. So the pods are locked down now, right?**

Not necessarily. The chart's NetworkPolicy blocks all ingress to the tunnel pods only when your cluster's network plugin enforces it. Confirm that your plugin does before you count on that protection.

The check is important because the stack's proxy (`mcp-proxy`, which the chart calls `gateway`) doesn't authenticate whoever calls it. Any process with a network path to the proxy also has a path to the MCP servers that the proxy routes to. On a cluster that doesn't enforce the policy, you can't assume that ingress to the pods is blocked.